# Worked example: reading the claims of a Claude sign-in

An app that uses signing in with Claude (a Beta Service) requested `openid email` with a `nonce`. After validating the ID token, it finds these claims, among others. Values in angle brackets are placeholders.

```json
{
  "sub": "<opaque identifier>",
  "jti": "<unique token ID>",
  "nbf": "<time>",
  "auth_time": "<time>",
  "nonce": "<value the app sent>",
  "email": "dana@example.com",
  "email_verified": true,
  "amr": ["otp"]
}
```

*Who is this?* The app looks Dana up by `sub`, an exact, case-sensitive match on a string of at most 255 ASCII characters, without picking it apart. The value stays the same for her account in this app. A second app from the same developer would see a different one, because `sub` is pairwise.

*What describes the token?* `jti` identifies this particular ID token, and `nbf` marks the time before which it isn't valid. `nonce` echoes the authorization request and would be missing had the app sent none. `auth_time` records when Dana last authenticated to Claude.

*How did she sign in to Claude?* `amr` is an array with a single value. Here `otp` points to an emailed sign-in link, a sign-in code or an organization invite link. The other value, `fed`, covers Google, Apple, Microsoft and single sign-on. For anything else the claim is left out.

*Why is the address verified?* Suppose Dana used a code that Anthropic emailed to that address: that is one of three routes to `true`. The others are Google, when it reports the address as verified, and her organization's single sign-on, when the address is on one of the organization's verified domains.